**Platform limits of `drop_block_probe.py`**

As a first-party tool, the Python probe `drop_block_probe.py` authenticates against `/v1/messages` with Anthropic credentials. Captures of request bodies recorded on Amazon Bedrock or Google Cloud Vertex AI are outside what it can replay. For traffic on those two platforms, preserved thinking (the check that binds thinking blocks to earlier history on models such as Claude Opus 5.5) is observed by sending requests with the account's own client and reading `input_transformations` from the responses.